One way to find work that would benefit from an AI thinking partner is to look over a calendar and pick out a few suitable tasks. A user can do this by hand or ask Anthropic's assistant Claude to do it. For Claude to review the calendar and point out tasks it could help with, the calendar must already be connected to Claude through a connector.